**Q: Claude Code showed me "Usage credits required for 1M context", so I went and turned usage credits on. It should pick that up in the session I already have open, right?**

No, you need to restart Claude Code. Usage credits that are turned on in the middle of a session take effect only after a restart. Claude Code 2.1.268 updated the "Usage credits required for 1M context" message to say exactly this, so on that version the notice itself tells you about the restart. Close Claude Code and start it again for the credits to take effect.